Every new chat, a neuroscience PhD student retypes the same three paragraphs about his mouse model. On Fridays he trawls journal sites for new papers, and whenever a new AI model is announced he cannot tell whether it would do his tasks any better.

AI Fluency for Scientists (beta), a course on Claude Academy, has learners build three things that match these chores. One is a workspace in which Claude already knows the learner's research, which ends the repeated explaining. Another is an agent that looks for new papers in the learner's field and reports back every week. The last is a benchmark of five tasks that reveals whether a newly released model is better at the learner's own work. He would finish the course holding all three.